Turning a meeting recap into a Zoom Doc through MCP (Model Context Protocol) tools requires a change of server partway through. After finding the meeting with `search_meetings` and fetching its assets with `get_meeting_assets`, Claude moves to the dedicated zoom-docs-mcp server, where `create_file_with_content` takes a `file_name` and the `content`:

```text
Step 1:
search_meetings
  q: "Q1 planning"

Step 2:
get_meeting_assets
  meetingId: "MEETING_ID_OR_UUID"

Step 3:
switch to the dedicated zoom-docs-mcp server

Step 4:
create_file_with_content
  file_name: "Q1 Planning Summary"
  content: "# Decisions\n\n- ..."
```

These four steps are the "Search Then Create a Zoom Doc" pattern in the zoom-mcp skill of the partner-built Zoom plugin in Anthropic's knowledge-work-plugins repository.